**Request ID and `stop_details` for support**

The request ID and the response's `stop_details` are the two items to send when asking support for help with server-side fallback, the Claude API beta that retries a refused request on another model through the `fallbacks` parameter. The `stop_details` field is also worth reading yourself, alongside `usage.iterations`, to find the cause when a response is still a refusal.